"Unknown error: None" is all that the log shows when a bike-share company asks Anthropic to check its Google Cloud Storage bucket. The logging code prints only `error.details.error_code`, and this 400 response arrived without one.

The call is the Admin API's activate request on Claude Platform. It checks an External Storage, which is Anthropic's record of a bucket for customer-owned storage in Enterprise Frontier Safeguards (beta). If Anthropic refuses the bucket's region, project number, or bucket name, the request returns a 400 that has no `error.details.error_code`. The response's `message` tells the developer what to do.

The fix for the logger is to print `message` whenever the code is absent. A failed setup check looks different: that 400 carries the code `storage_verification_failed` and lists its messages in `error.details.failed_checks`.